One agent doing everything has become unwieldy for a game studio's localization tool. The developer wants a lead agent that hands translation, terminology checking and layout review to helpers, and he has started sketching a home-made dispatcher.

Claude Managed Agents (beta) supports coordination of multiple agents and subagents through the `multiagent` field, which is set on the agent:

```
multiagent: {
  type: "multiagent_20261001",
  subagents: {...},
  workflows: {type: "enabled"}
}
```

The `subagents` value, elided here, configures the subagents. Enabling `workflows` lets the agent run many agents in phases as a background workflow run. The config goes together with a line in the system prompt that says when to start a run.

The studio's client code should also account for two things that multiagent coordination involves: session threads and cross-posted tool confirmations.